**How the road trip planner resumes after a reconnect**

Resuming a chat depends on one step: fetching the event log again from `/api/session` whenever the EventSource connects or reconnects, and only then trusting live events. The step is needed because previews are never persisted and the Managed Agent session stream tails events rather than replaying them. Removing that fetch as an optimization would remove the app's whole resume mechanism, so it is listed as an invariant of the road trip planner in anthropics/claude-quickstarts.